**A screenshot in our team wiki shows a full setup token for our Claude Enterprise MCP tunnel. Nobody seems to have used it. Can we delete the image and move on?**

No, treat it as a leak. The response is triggered in either of two situations: you find a connect token or a setup token where others can read it, or you suspect that someone copied one. A readable screenshot meets the first condition, and no evidence of theft or misuse is needed. Until that setup token is revoked, anyone holding it can add or revoke a certificate authority on the tunnel. Have an Owner or Primary Owner open the tunnel's page from **Organization settings > Tunnels** in claude.ai and start right away.